Running a read query and running a write query are handled separately when Claude works with a user's PlanetScale databases. Reads go through `planetscale_execute_read_query`, and writes go through `planetscale_execute_write_query`. The two names differ only in the word `read` or `write`. Both are among the 15 tools of the PlanetScale connector, a Claude marketplace listing for authenticated access to Postgres and MySQL databases.